Priya runs IT operations for a design studio, and she needs the actual spreadsheet that a colleague attached to a Claude conversation. Knowing that an attachment existed is not enough, because she wants the bytes on disk so she can open the file.

The Claude Compliance API covers this with its "Download file content" endpoint. A GET request to `/v1/compliance/apps/chats/files/{claude_file_id}/content` returns the binary content of a file referenced in chat messages. Priya puts the file's ID in place of `{claude_file_id}` and sends the request to `https://api.anthropic.com`:

```bash
curl https://api.anthropic.com/v1/compliance/apps/chats/files/$CLAUDE_FILE_ID/content \
    -H 'anthropic-version: 2026-10-21' \
    -H "Authorization: Bearer $ANTHROPIC_COMPLIANCE_API_KEY"
```

What comes back is the file's own binary content, which she can store and open.